A solo developer runs a recipe-planning app on an earlier Claude model. He wants to move to Claude Sonnet 5.6 but dreads searching the codebase by hand for everything that might fail.

The `/claude-api` command lets Claude help, given a request in plain language. A cautious first step asks for a report with no changes:

```text
/claude-api list what breaks moving to claude-sonnet-5-6. Don't edit code.
```

After reading the list, he can request the migration itself:

```text
/claude-api migrate this project to claude-sonnet-5-6
```

His prompts can be handled separately, limited to problems that he agrees are real:

```text
/claude-api update this project's prompts for claude-sonnet-5-6. Only fix behavior that I confirm.
```

The command also suits a new project, through `/claude-api build a small app that uses claude-sonnet-5-6`.